Nested `.claude/skills` directories, those located somewhere below the root of a mounted GitHub repository, receive different treatment from the root one in Claude Managed Agents (beta). Their skills are left out of what the agent is told about at session start. They aren't unreachable, though: such skills can still surface when the agent reads files under that subtree, for example while working inside a package subdirectory that holds its own `.claude/skills`.